**Turning Anthropic's human review on or off for a Workspace**

Switching off Anthropic's human review for a Claude API Workspace is possible only with Anthropic's approval. The choice between on and off applies to the Workspace going forward from the change, and it is expressed as a `type` of `"enabled"` or `"disabled"`. The setting is `inference_data_privacy.human_review` in the beta Update Workspace method, sent with the `efs-2026-10-01` beta value.

```
POST /v1/organizations/workspaces/{workspace_id}
anthropic-beta: efs-2026-10-01

{ "inference_data_privacy": { "human_review": { "type": "disabled" } } }
```